The Binder Gauntlet guide in Anthropic's anthropics/life-sciences repository tells organisations adapting its declared use case template to replace every bracketed item and to name the target classes they actually work on. Its reason is that a reviewer reads the phrase "named targets in our discovery portfolio" together with that list. A team whose first runs use only the guide's public sample target can add: "Initial evaluation uses public PD-L1 structures that the guide's sample script fetches from the Protein Data Bank."